### Picking up a server's new tools without reconnecting

A connected Model Context Protocol (MCP) server can alter its set of tools, prompts, or resources in the middle of a Claude Code session. Someone working in an interactive terminal gets the new list automatically, because Claude Code requests it from the server. Runs started with `claude -p` (non-interactive mode) and Agent SDK sessions get a narrower update: the tool list is refreshed, and the prompt and resource lists are not. In each case the trigger is a notification from the server named `list_changed`.